`/v1/sessions`, together with `/v1/agents` and `/v1/environments`, is an endpoint of Claude Managed Agents (beta) to which the product's data handling statuses apply. All three are not eligible for HIPAA. They are also not eligible for zero data retention (ZDR), with one exception: self-hosted Managed Agents under Legacy ZDR. Sessions are stateful resources, and their transcripts persist until deleted.